**Q: I list our Workspaces with Anthropic's Terraform provider, but I see nothing about data privacy or human review. Where do those settings show up?**

They are in `inference_data_privacy`, a read-only attribute on each item that the `anthropic_beta_workspaces` data source returns. Terraform reads it only if you put `efs-2026-10-01` in `betas`, the list of values sent in the `anthropic-beta` header:

```hcl
data "anthropic_beta_workspaces" "all" {
  betas = ["efs-2026-10-01"]
}
```

The attribute has three nested read-only attributes: `human_review`, `safeguards_storage` and `transcripts_storage`. Together they describe where the Workspace's retained inference data and transcript copies go, and whether Anthropic's human review applies. `safeguards_storage` is included even if your organization doesn't have External Storage enabled, while each of the other two has a value only if the corresponding feature is enabled.